An individual who wants to pay less for Claude Pro than monthly billing would cost can switch the billing period. Paying one charge per year brings a discounted rate, and this option is the Pro plan's annual subscription. Pro is the paid Claude chat plan for individual consumers in supported locations.